# Design note: an internal administration tool on the Anthropic Java SDK

**Scope.** The tool reads organization data, lists user profiles, works across several workspaces and manages Managed Agents vault credentials. This note records which Anthropic Java SDK release introduced each dependency.

**Organization data.** Support for Organization API endpoints arrived in 2.58.0 (2026-08-26), and those endpoints became generally available later, in 2.67.0 (2026-09-30). Release 2.60.0 (2026-09-01) added organization compliance settings in the Admin API and pagination on the organization rate limit list endpoints, so the rate limit screen is designed to read pages. Usage reports gained Claude Tag category and user breakdowns in 2.61.0 (2026-09-04).

**User profiles.** The profile table sorts alphabetically with `order_by=name` and shows `external_user_onboarded_at`; both came in 2.60.0. The detail view uses `external_user_details`, which 2.62.0 (2026-09-10) added together with the `user-profiles-2026-09-04` beta value.

**Workspaces.** Two features cover opposite directions. For outgoing calls, 2.61.0 added the `workspace_id` request option, meant for multi-workspace credentials. For responses, 2.55.0 (2026-08-18) had already added helpers that access the workspace ID in response headers, and the tool logs that value.

**Vault credentials.** The input field for a refresh token allows 8192 characters, matching the Managed Agents vault limit as raised in 2.61.0. The same release kept vault credential secrets out of Terraform state by means of write-only arguments.

**Decision.** The newest dependency is `external_user_details`, which makes 2.62.0 the minimum version. A build without the profile detail view could run on 2.61.0, and a team that wants the Organization API endpoints at general availability would choose 2.67.0 or later.